A process at an investment firm is ready for its next stage of delegation to Claude when evals (evaluations) indicate that the agent's work has reached the owner's standard. The owner sets the bar, the evals show whether it has been met, and each process advances on that basis. This staged handover of work is laid out by Anthropic in the guide "The AI Investment Firm".